An IT coordinator at a community college keeps a list of where each library in the college's apps comes from. A new tutoring page uses Zoom's React hooks for video, and he needs the official home of that code.

The official GitHub repository for the `@zoom/videosdk-react` React SDK is `zoom/videosdk-react`, at https://github.com/zoom/videosdk-react. The package provides custom hooks and components for integrating Zoom Video SDK into React apps.

The same repository appears in the install steps given by the Zoom plugin's React hooks reference. The core SDK is installed by name, and the React SDK is installed from a v0.0.1 release file in that repository:

```bash
npm install @zoom/videosdk
npm install https://github.com/zoom/videosdk-react/releases/download/v0.0.1/zoom-videosdk-react-0.0.1.tgz
```

The coordinator should record `zoom/videosdk-react` for the SDK itself. The repository anthropics/knowledge-work-plugins is a different one, holding the Zoom plugin for Claude that documents the SDK.